**One rule per client, and the client list is growing**

Each time a marketing agency signs a client, its onboarding tool adds a rule so that Claude can reach the client's website. The tool's own counter reads 460 when the next request fails with `400` and `domain_limit_exceeded`.

The counter is missing the rules that colleagues created themselves. In the Claude Tag API (beta, Claude Enterprise organizations only), these rules are domain entries, and they can be added until a Bundle holds 500. That total includes entries that people added, so 460 from the tool and 40 from staff fill the Bundle.

For an accurate count, the tool can page through `GET /domains` at `https://api.anthropic.com/v1/organizations/claude_tag/bundles/{bundle_id}`, which returns the Bundle's entries as a paginated list. `DELETE /domains/{domain_id}` removes entries for former clients, except those whose `read_only` field is `true`.